**Q: I just got verified for Claude for Teachers. I figure I need to dig through the settings and opt out so my chats aren't used to train models. Is that how it works?**

No opt-out is needed. Anthropic states that in Claude for Teachers, "Training is off by default for every verified educator account." A verified account therefore starts with model training on its content turned off. Anthropic adds that "Your conversations stay yours," and both free plans, the one for verified US K-12 teachers and the one for US K-12 schools and districts, list "Models are never trained on your conversations" among their features.